**Which kind of compaction is compatible with async tools?**

Compaction at a token threshold, which is a `context_management` edit, works with async tools in the Messages API. Compaction on demand, the `compaction` parameter, is refused whenever `messages` include a running result (`status: "running"`) or a late result (one that follows an earlier result of the same call). The 400 error reads `` `compaction` cannot be used with a running or late `tool_result` ``, and it still applies after every call has ended.

So omit the `compaction` parameter and shorten the conversation at a token threshold instead. One condition: `messages` must not hold a `compaction` block that compaction on demand returned earlier, because the API rejects threshold compaction on such a request.